**Q: What does this Claude Tag error mean? "request blocked: this credential lists allowed API paths, and this path is not under one of them or could not be read safely"**

It's an HTTP 403 from Claude Tag's federated agent access, and it concerns an authorization server connection that has **Allowed API paths** listed. One of two things happened. Either the path of Claude's request isn't under any of the listed paths, or the path contains something that **Allowed API paths** can't contain. To tell which, compare the path Claude used with the **Allowed API paths** in your own records. Keep in mind that capitalization must match and that `*` matches only a literal `*`.